**Prompt cache lifetime**

A prompt cache entry on the Claude API lasts five minutes by default, and every read refreshes it. Traffic that keeps reading the entry within that window therefore keeps it alive. Once more than five minutes pass with no requests, the next one pays for a cold prefix, meaning the repeated start of the prompt is processed without help from the cache.